**Java SDK: snake_case or camelCase for the retired key and bucket fields in EFS data controls?**

They are camelCase with a lowercase first letter, and the PHP SDK uses the same spellings. For the beta data controls API, which sets a Google Cloud project's keys and buckets for Enterprise Frontier Safeguards (EFS), the names map like this:

- `retired_keys` is `retiredKeys` in Java and PHP.
- `retired_buckets` is `retiredBuckets` in Java and PHP.
- `expires_at` is `expiresAt` in Java and PHP.

A Cloud KMS key or Cloud Storage bucket lands in `retiredKeys` or `retiredBuckets` only after EFS stops using it for new data. The `expiresAt` time listed there is the point until which you keep it working, with its granted access intact.